**Q: What happens if I say no when Claude in Chrome asks for permission on a website?**

Choosing "Decline" prevents Claude in Chrome from taking the action it asked about. From there, you can try a different approach or skip the task.

"Decline" is one of three options on the **New permissions required** prompt, which appears in the extension side panel, Claude Cowork, or Claude Code on sites where Claude needs approval for every action. The other two are "Allow this action," which permits one action only, and "Always allow actions on this site," which grants ongoing permission and is meant only for websites you completely trust.